After a botched change, a newly hired administrator wants to point Cowork's telemetry back at wherever it went before. She looks up the earlier destination in the change history and finds a placeholder word where she expected an address.

She is reading `previous_otlp_endpoint` in the `org_cowork_otlp_settings_updated` activity of the Claude Compliance API feed (`GET /v1/compliance/activities`). This field describes the OpenTelemetry export endpoint before the change, and it can hold two placeholders that mean different things:

- `<redacted>` means the endpoint was set and its value is not recorded.
- `<unavailable>` means that whether the endpoint was set is not recorded.

With `<redacted>` she knows an earlier destination existed, though this activity cannot give her the address. With `<unavailable>` she cannot tell from the activity whether one existed at all. Neither string is an address to copy back into the settings.